Mei maintains documentation for an open-source library. She has already defined a specialized helper in Claude Code for editing docs, yet she begins each session by pasting in the same instructions to make the main conversation behave like that helper.

The `agent` setting removes that step. A subagent in Claude Code is a named agent that has its own prompt, tools and model, and `agent` starts sessions as the subagent it names, with that prompt, those tools and that model.

The key can go in any settings file. Mei can put it in the docs repository's `.claude/settings.json` or `.claude/settings.local.json`, or in her user file at `~/.claude/settings.json`. An organization can also set `agent` in the managed settings it deploys.